**Harness paths**

Harness paths are the files that make an eval run in the `/claude-api hillclimb` workflow, which improves a Claude-powered app over repeated rounds against a fixed eval. They cover three things: the runner script, the grader, and any file that the eval command executes. The user names these files during setup, in the same step that fixes what may be edited. They are then written to `_state.json`, the loop's saved state, under `harness_paths`, and each path is expressed relative to the repository. The runner checks the listed files for changes before it starts.